The sample `test-generator` agent in the plugin-dev plugin's AI-Assisted Agent Generation Template has a system prompt with a numbered "Test Generation Process" of five steps. The agent begins with the code under test, works out what can be tested and how, and ends by adding assertions and error cases. The steps in the prompt read:

```markdown
**Test Generation Process:**
1. Read target code
2. Identify testable units (functions, classes, methods)
3. Design test cases (inputs, expected outputs, edge cases)
4. Generate tests following project patterns
5. Add assertions and error cases
```